A support engineer is debugging an MCP client that gives up when its first POST to a customer's long-running server returns `405`. She suspects that the server is simply old.

The Model Context Protocol (MCP) specification, revision 2026-07-28, defines the next step for clients that want to support the deprecated HTTP+SSE transport (2024-11-05). Two conditions must both hold: the POST failed with `400 Bad Request`, `404 Not Found` or `405 Method Not Allowed`, and the body is not a recognized modern JSON-RPC error. A modern server returns such an error for an unsupported version, an unknown method or a header-validation failure. The client should then send a GET to the same URL, expecting a Server-Sent Events (SSE) stream whose first event is `endpoint`. Once that event arrives, it can assume the old transport and should use it for all subsequent communication.